During a HubSpot cleanup, some things deserve a later look yet do not fit an update to any field. Anthropic's Small Business plugin does not make up a new activity type for them, since its `crm-autopilot` skill is told to stay with HubSpot's standard engagement vocabulary and avoid custom types. Instead, the skill flags the item for future review by filling in `hs_note_body` on a Note, the activity type `NOTE`.